At a university's central services office, Marisol oversees Claude Enterprise for several departments. She needs a ceiling for the whole institution, tighter budgets for some teams, and a warning before anyone hits a cap.

Claude Enterprise's cost controls, as Anthropic lists them in its webinar "Controlling Cost and Maximizing Value: Guidance for Enterprise Admins," include spend limits at three levels: org, group and member. Marisol can set one for the whole organization, others for departments as groups, and others for individuals. Threshold alerts are available for both admins and members. Model defaults and model access are also controls; they matter because Anthropic names the model doing the work, along with tokens used, as what drives the bill.